An inventory chatbot is sold to retailers who each run it on their preferred cloud. Its developer has built discounted retries for refused requests against the Claude API and wonders whether customers on AWS, Google Cloud or Microsoft can have them too.

They can. Fallback credit, which bills a retry on another model at cache read prices when the retry sends the refusal's credit token, is offered on all of these platforms:

- Claude API
- Amazon Bedrock, including bedrock-runtime
- Claude Platform on AWS
- Claude Models on Google Cloud, both Anthropic managed and Google managed
- Microsoft Foundry

Its status is beta on each one, and the beta header is `fallback-credit-2026-07-01`. Two platform differences matter. On Amazon Bedrock and Google managed Claude Models on Google Cloud, the token is bound to the caller identity. Some cloud platforms can also leave out the `fallback_has_prefill_claim` flag.